**`BetaManagedAgentsTextBlock.Type` in Claude Java SDK v3**

`BetaManagedAgentsTextBlock.Type` was a nested enum class with the single member `TEXT`. Java SDK v3 (Claude API version `2026-10-21`) removes enums of this kind from required fields and makes each field a `JsonValue` that the builder fills in, matching how `TextBlockParam` already worked. Nearly all affected fields are the `type` of a class under `com.anthropic.models.beta`, in the `agents`, `deploymentruns`, `deployments`, `dreams`, `environments`, `memorystores`, `sessions`, `userprofiles`, and `vaults` packages. Optional fields are exempt: the `type` of `BetaManagedAgentsBashToolConfigParams` keeps its enum.